A game studio's localization agent, written in Java, works through dialogue files over long runs. Its developer tracks token use in a counter variable and would prefer to state a token allowance for the task on the request itself. Task budgets on the Claude API do that.

In the Java SDK, task budgets are beta. The request uses `client.beta().messages()` and the `MessageCreateParams` from `com.anthropic.models.beta.messages`, not the non-beta class of the same name. The budget is not a top-level builder call; it is nested inside the output configuration:

```java
.outputConfig(BetaOutputConfig.builder().taskBudget(BetaTokenTaskBudget.builder()...))
```

Read from the inside out, a `BetaTokenTaskBudget` is passed to `taskBudget(...)` on the `BetaOutputConfig` builder, and that configuration is passed to `.outputConfig(...)` on the request.